**Can't find a plugin browser in the Claude Code plugin for JetBrains. And how do plugins get loaded in the Agent SDK?**

Neither has a plugin browser of its own. The JetBrains plugin runs Claude Code in the IDE's terminal, so you install plugins there the same way you would in any terminal session, for example by typing:

```text
/plugin install commit-commands@claude-plugins-official
```

That form installs at user scope without a confirmation step and requires Claude Code v2.1.339 or later; running `/plugin` alone opens the **Discover** tab so you can browse instead. The Agent SDK takes a different route: you load plugins through the SDK's plugin option.